**The organization setting as the main switch for artifact features**

The organization setting for a Claude artifact feature has to be on before custom roles on an Enterprise plan can control which users get it. This is true even when only a few people need the feature. While it's off at the organization level, nobody can use it, whatever role they hold.